Comparing request logs for a community-theater ticket bot, an engineer notices what the unreadable flagged chats share: each was sent with an identifier for the end user attached, while the ones that load were not.

User profiles can cause a lasting 404 on Safety Cases API message reads, which are requests to read a flagged message. On Claude Platform there are two such causes. The message was sent with a user profile and the credential can't read such messages, or the `anthropic-user-profile-id` header doesn't match the message. There, she checks both the credential and the header value. On Claude Platform on AWS or Claude Models on Google Cloud (Anthropic managed), having sent the message with a user profile is itself a possible cause. If a message remains unreadable after a later retry, she turns to its Transcript or her own logs.